**I study for the bar on my own, without a commercial course. Will the study-plan skill still ask how its plan should fit around a prep course?**

No. In the Law Student plugin of Anthropic's claude-for-legal GitHub repository, the `/law-student:study-plan` skill has a step numbered 2.5, "Supplement vs. replace", which settles how its plan relates to a course calendar. That step applies only when the `Prep course` field in your practice profile, `~/.claude/plugins/config/claude-for-legal/law-student/CLAUDE.md`, names a structured commercial prep course. When the field says `self` or `N/A`, the step is skipped, because there is nothing to supplement. A student enrolled in a commercial course already has a calendar from that course, so the skill has to decide what role its own plan plays.